**Q: Worst mistake on the outreach-composer gotchas list?**

Sending at volume to inferred email addresses, meaning addresses guessed from a pattern rather than verified. The gotchas file for outreach-composer, a skill in Anthropic's Small Business plugin, calls this the most damaging failure on its list and says the owner has no way to see it coming.

The damage spreads beyond the campaign. Bounces at volume get the sending domain flagged, which degrades the owner's real customer email for months, and "nobody connects it back to an outreach batch from July." The file's example of the mistake is sending to all 12 contacts in a batch, including the 3 whose addresses were pattern-guessed.